The Claude SMB Tour's exit surveys, 635 in total, showed that the guided build session was the highlight attendees cited most often, and that the most common request was more of it. Nearly two-thirds of attendees asked for hands-on help implementing AI after the workshop. The tour was Anthropic's series of free half-day workshops, each pairing AI fluency training with a hands-on Claude Cowork session, and Lina Ochman of Anthropic published these results on September 10, 2026.